An orchard cooperative wants an agent that works through harvest spreadsheets over many turns, built on Managed Agents. In the prototype, some runs drag on, and the developer cannot tell which turn or tool is responsible. The hosting platform is still undecided.

OpenTelemetry tracing shows those steps. A session gets a span (one step in a trace) for each Sessions API request and an `anthropic.session.turn` span for each agent turn. Grouping by `anthropic.session.id` gathers a whole session across traces.

The hosting choice decides whether this is on offer. Managed Agents tracing has the status "Available", on all models, for the Claude API, Claude Platform on AWS and Claude Models on Google Cloud (Anthropic managed). It has no entry for Amazon Bedrock, Amazon Bedrock (bedrock-runtime), Claude Models on Google Cloud (Google managed) or Microsoft Foundry, where only the Messages API is listed. The cooperative should pick one of the first three.